Before letting his accountants try an AI agent on month-end work, a finance director asks one question: who signs off before anything leaves the building? For the ten financial services agent templates that Anthropic announced on May 5, 2026, the answer is his own people. Anthropic states it plainly: "Your team reviews and approves the work before it goes to a client or gets filed." The templates are ready-to-run agents for jobs such as building pitchbooks, screening KYC files and closing the books, and the approval step belongs to the firm using them. In practice, the order is that the agent does the work, the firm's team reviews and approves it, and only then is it sent to a client or filed. The director should therefore decide which of his staff will do that review.